**Matching saved IDs to path placeholders**

An inventory spreadsheet at a pharmacy software vendor has a single "ID" column, with rows such as `btgt_…` and `apr_…` mixed together. The developer importing it must work out which value fills which slot in a request path.

These are identifiers from the Claude Tag API, which manages Claude Tag in Slack and is in beta for Claude Enterprise organizations only. Each kind related to a Claude Tag Bundle has its own prefix:

| Prefix | Kind | Path placeholder |
| --- | --- | --- |
| `capp_` | Bundle | `{bundle_id}` |
| `btgt_` | Bundle target | `{target_id}` |
| `apc_` | Bundle credential | `{credential_id}` |
| `apr_` | Domain entry | `{domain_id}` |

Each value is also the `id` field on its resource. The importer can sort rows by prefix, taking care with `apc_` and `apr_`, which differ by one letter. An `id` that isn't a valid identifier of its kind returns `400`.